**Q: We've got a nasty bug in our MCP SDK and loads of people are hitting it. Connections, messaging, tools, resources and prompts all still work, though, and it isn't a security hole. What priority should it get?**

That description matches `P1`. Model Context Protocol (MCP) SDK repositories use the priority label `P1` for a significant bug affecting many users.

The number of people affected is not part of the `P0` definition. `P0` is for a security vulnerability with a CVSS score of 7.0 or higher, or for a core functionality failure that prevents basic MCP operations, and your bug is neither. Below `P1` sits `P2`, for moderate issues and valuable feature requests. As with every priority label, apply `P1` only if the issue is actionable.